A gardening advice service notices that its Claude agent keeps quoting low-quality content farms. The developer would prefer answers drawn from a handful of horticultural society sites. For now he filters links out of finished answers with a regular expression.

Claude Managed Agents can restrict web search and web fetch directly, using `allowed_domains` and `blocked_domains`. For a short list of trusted sites, `allowed_domains` is the match. To shut out a few known offenders, he would look at `blocked_domains`. Both come with rules and validation errors, so the lists need to be written to those rules.

Two other controls also apply in a session: `allowed_hosts` and the organization's Console web settings. When a site is unexpectedly unreachable, he should check those as well. The rules, the errors and mid-session changes are covered at `https://platform.claude.com/docs/en/managed-agents/tools-web-restrictions.md`.